`pptx-author`, the skill in Anthropic's financial-services repository for writing PowerPoint decks to disk in headless managed-agent runs, sets this convention: "Every number traces to the model." The model workbook it names is `./out/model.xlsx`. If a figure in the deck comes from that workbook, Claude is told to footnote the sheet and the cell it was taken from.